Noah, a freelance JVM developer, needed his Kotlin tool server to stay alive while a client was connected and to finish when the client was done. His first attempt was an endless sleep loop at the bottom of the startup function, which never noticed the connection ending.

The Kotlin Model Context Protocol (MCP) weather server tutorial waits on the session instead. Here `server` is the MCP Kotlin SDK `Server` and `transport` is a `StdioServerTransport`:

```kotlin
runBlocking {
    val session = server.createSession(transport)
    val done = Job()
    session.onClose {
        done.complete()
    }
    done.join()
}
```

`server.createSession(transport)` starts the session. The `Job` named `done` is completed inside `session.onClose`, and `done.join()` waits for that completion, so the server keeps running until the session closes. This block is the last part of the tutorial's `runMcpServer()` function, and Noah puts it where his loop was.